It is late, a launch is tomorrow, and a solo founder building a recipe assistant wants a quick look at how much Claude traffic her organization may send. She has a terminal open and an API key in an environment variable, and no wish to write a program.

One curl command against the Claude API is enough. It calls `GET /v1/organizations/rate_limits`, which lists the organization's Messages API rate limits:

```bash
curl https://api.anthropic.com/v1/organizations/rate_limits \
    -H 'anthropic-version: 2026-10-21' \
    -H "Authorization: Bearer $ANTHROPIC_API_KEY"
```

The key travels as a bearer token in the `Authorization` header, read from `ANTHROPIC_API_KEY`. The `anthropic-version` header, set here to `2026-10-21`, is optional for this endpoint. Because the command sets no `limit`, she receives every entry in a single page of JSON.